`lessons.md` is the file that the fictional runner-infra triage example in Anthropic's oncall-kit points to under Known causes. That part of the example does not list causes itself. It consists of one instruction: check `lessons.md` for entries tagged `#runner-infra` before theorizing about why CI runner infrastructure is failing.